A mapping company splits aerial-photo labeling among agent threads that run side by side, and its developer needs one duration to store next to each job's runtime charge. A Claude Managed Agents (beta) session offers two fields named `active_seconds`, and they measure different things.

`usage.active_seconds` is the cumulative time during which at least one thread was running. When threads overlap, the shared stretch counts once. Runtime cost is priced on this duration, which makes it the value to store.

`stats.active_seconds` adds together the active time of every thread separately. If two threads work through the very same 60 seconds, the `usage` figure grows by 60 while the `stats` figure grows by 120. That second number describes total thread effort and is not the basis for the runtime charge.